**Comparison: connectors and plugins versus service partners in the Claude Marketplace**

Two of the categories in Anthropic's Claude Marketplace differ in kind. Connectors and plugins are things a customer adds. Service partners are firms a customer connects with.

| | Connectors and plugins | Service partners |
|---|---|---|
| What the customer does | Adds them | Connects with a consulting partner or system integrator |
| Examples Anthropic named | Atlassian, Google, Microsoft, Notion, Salesforce | Accenture, Boston Consulting Group, Deloitte |
| Route to a listing | Create one using MCP and Agent Skills | Join the Claude Partner Network |
| Who takes that route | Companies building for teams that use Claude | Firms offering consulting or systems integration |

**Connectors and plugins.** Anthropic counted more than 2,000 of them as available at the September 23, 2026 launch. A builder who wants to reach Claude teams this way creates a connector or plugin with two technologies, the Model Context Protocol (MCP) and Agent Skills. Anthropic calls both open standards and says it pioneered them.

**Service partners.** These come from the Claude Partner Network. A customer works with one to build its AI strategy and roll Claude out across its organization. From the partner's side, joining the network is what puts a consulting or integration firm in the marketplace, where Claude customers can find it and make contact.

The entry requirement is the clearest contrast: one route calls for building a connector or plugin on the two standards, while the other calls for joining the Claude Partner Network.